Kenji handles revenue operations and has a half-finished automation: one step must talk to an outside application, and he isn't sure the link will work. He also has a procedure that he would like to package so it can be used again.

Both needs fall under the Tines 3B connector for Claude, which manages connectors and skills in a 3B tenant. Claude can connect workflow steps to third-party apps, test connections, and create or publish reusable Agent Skills. The tools include `connect_step_to_app`, `disconnect_step_from_app`, `get_connector_docs`, and `create_skill`. Kenji can ask Claude to connect the step to the third-party app and then test the connection. For the procedure, he can have Claude create an Agent Skill and publish it for reuse.